Priya builds a support dashboard for an insurance company. Her agents run on Claude Managed Agents through Amazon Bedrock, and a reviewer wants to see everything that happened in one particular line of work inside a session. Priya has been copying log lines by hand to piece that history together.

Claude Managed Agents on Amazon Bedrock has an endpoint for this job, called List Session Thread Events. It lists the events of one thread within a session. The method is `GET`, and the path names both the session and the thread:

```
GET /anthropic/v1/sessions/{session_id}/threads/{thread_id}/events
```

Priya fills in the ID of the session and the ID of the thread the reviewer cares about, sends the request, and renders the returned events in her dashboard. Anthropic documents this endpoint among its beta APIs, and its example request carries the header `anthropic-beta: managed-agents-2026-04-01`.